Before adding a grocery extension to Claude, Sofia, a software tester by trade, likes to see exactly which operations it exposes. She wants the names, not a summary.

The Carrefour plugin's page in the Claude marketplace lists eight tools, the named operations that the plugin provides:

```
set_pickup_mode
search_store
set_store
auto_select_delivery_location
get_user_info
search_products
search_multiple_products
add_to_cart
```

Sofia can sort them by name. Two refer to stores: `search_store` and `set_store`. Two refer to pickup or delivery: `set_pickup_mode` and `auto_select_delivery_location`. Two refer to product search: `search_products` and `search_multiple_products`. That leaves `get_user_info` and `add_to_cart`. None of the eight names mentions checkout, and the Carrefour listing says the user finalizes the order in one click on the Carrefour.fr website.